**Q: So once I pick an enforcement posture in the ip-legal setup, that topic is finished, right?**

Not yet. After you choose Aggressive, Measured or Conservative, the cold-start interview in Anthropic's claude-for-legal ip-legal plugin drills in with three follow-ups. First, when do you send a cease-and-desist (C&D)? It wants the trigger pattern in your own words. Second, when do you send a soft letter first, and who gets it? Its examples are individuals, small commercial users and sympathetic counterparties. Third, when do you just file? It suggests repeat infringers, counterparties with known willingness to fight, and situations where the clock is running.